**Q: With `egress.mode: fqdnGke` and a short host list, is data exfiltration from a Claude Managed Agents sandbox impossible?**

No. This GKE-only mode of the `cma-sandboxes` Helm chart, which needs Dataplane V2, filters where a sandbox connects, not what it sends or which names it looks up. Code inside can ask cluster DNS to resolve any name and send data out inside those lookups, to whoever runs the name server of a domain it chooses.

Unlike `publicInternet`, the mode has no list of excluded internal ranges. It trusts each listed name's DNS to say where the host is, so put only hosts whose DNS you trust in `egress.fqdnGke.hosts`.

Being hostname-based, it does not match a connection to an IP the sandbox never resolved, or to an address a permitted name resolved to earlier.